**Q: Where does the output of claude-cookbooks link-review end up?**

On the pull request, as a comment. The last instruction in `.claude/commands/link-review.md`, in the anthropics/claude-cookbooks repository, is marked as important and tells Claude to post its review with this GitHub CLI command:

```bash
gh pr comment $PR_NUMBER --body "your review content"
```

Here `$PR_NUMBER` stands for the number of the pull request, and the text passed to `--body` is the review itself, with "your review content" serving as a placeholder. The command matches `Bash(gh pr comment:*)`, one of the three entries in the file's `allowed-tools` frontmatter, next to `Bash(gh pr diff:*)` and `Bash(gh pr view:*)`.